**Q: How does `/pr-review-toolkit:review-pr` work out what to look at?**

The command, part of the PR Review Toolkit plugin, instructs Claude to establish the review scope from the state of the repository. Claude is told to check git status to identify changed files, to list the modified files, and to check whether a pull request already exists, using these two commands for the latter steps:

```
git diff --name-only
gh pr view
```

It then identifies the file types involved to decide which reviews apply. The plugin's review agents focus on what changed, since they analyze the git diff by default.